`otelHeadersHelper failed (OpenTelemetry export headers unavailable): <error>` is the line Claude Code writes to stderr in non-interactive mode with `-p` when the `otelHeadersHelper` script fails or prints output that doesn't meet its requirements. It replaces the terminal notification that interactive sessions show for the same failure. While the script keeps failing, telemetry exports fail and the backend receives nothing from the session.